*Is Section a Claude-only shop?*

No. Section, the AI workforce transformation company, uses multiple AI models. What Anthropic's case study reports is that Section consistently turns to Claude for one role in particular: strategic thought partner, meaning a counterpart for nuanced, strategic conversations. COO Taylor Malmsheimer explained the preference with a comparison: "When I upload a document to ChatGPT versus Claude, Claude feels more true to how a business person would respond." That is her impression from using both tools. She also said the preparation made her more confident going into board conversations as a relatively new executive.